**Why "navigation failed" is too little to send back**

A developer catches every exception from the browser and returns `Error: navigation failed`. Claude, running on a supported model such as `claude-sonnet-5-6`, receives three words that don't say which page was involved or what happened to it. A message like `Error: Navigation to https://example.com/status timed out after 30 seconds. The page may be unavailable.` supplies details that Claude can act on, since it reads failure text and adjusts accordingly. With the browser use tool on the Claude API, those details belong in the text content of the error `tool_result`, the one marked `is_error: true`.